**Checklist: what stops working the cloud way once `config.type` is `self_hosted`?**

Comparing the two Claude Managed Agents environment types for a design doc. Short answer preferred.

**Answer:** An environment with `config: {type: "self_hosted"}` executes tools in a container you control instead of in Anthropic's infrastructure. Three areas differ from a cloud environment:

1. Egress, the container's outbound network access, is yours to control. The `networking` block, with its `limited` and `unrestricted` policies, does not apply.
2. Resource mounting behaves differently for both `file` and `github_repository` resources.
3. Memory stores, the persistent cross-session memory resource, also behave differently.

The agent loop is the part that doesn't move; it stays on Anthropic's side. Any host restrictions on the container need to come from your own infrastructure.